Call history, call handling and contacts are reached through the Zoom Phone REST APIs, while `phone.*` events are served by a webhook endpoint. In the Zoom Phone architecture laid out by the partner-built Zoom plugin for Claude (found in the anthropics/knowledge-work-plugins repository), both of these branch off one component, which sits beneath the CRM web app. That component, tied to the REST APIs on one side and the webhook endpoint on the other, is the backend API layer.